**The same stale thinking block, different outcomes by model**

Identical edits to a conversation's earlier turns do not produce equally predictable errors across Claude models. Replaying a now-mismatched `thinking` block to Claude Opus 5.5, Claude Sonnet 5.5, Claude Haiku 5.5 or Claude Fable 5.1 without `prefix_mismatch_behavior` might return a 400 or might not. Claude Mythos 5.1 enforces the match by default. The 5.6 models, Claude Mythos 5.2 and Claude Fable 5.2 enforce it for all accounts and offer no record-only mode. The mechanism behind these outcomes is the preserved-thinking check.